**The `00-warmup/` breakout**

`00-warmup/` is one of the breakouts in Anthropic's Agent SDK workshop (`anthropics/agent-sdk-workshop`), the exercises in which you assemble an agent from pre-built tools and sub-agents. It uses the same briefing task as the workshop's guided demo, so that you can feel the transition from the demo to the breakout format. If you are new to the breakouts, `00-warmup/` is the place to start.